**Anthropic Java SDK 2.15.0**

Version 2.15.0 of the Anthropic Java SDK was released on 2026-02-19. On the API side it added top-level cache control, also called automatic caching, and it added the model claude-sonnet-4-6. The same release deprecated haiku-3. On the client side, 2.15.0 introduced an option for connection pooling.